Context editing (Claude API beta `context-management-2025-06-27`) clears old tool results from a transcript, and Claude Opus 5.6 and Claude Sonnet 5.6 receive no warning before it happens. With either model, test that the agent writes what it needs to memory before the results are gone. The other option is to name the tool in `exclude_tools`, which exempts it from clearing.